`@anthropic-ai/sdk` releases older than 0.121.0 have a beta tool runner that executes a turn's tools even when the turn ended with something other than `tool_use` or `pause_turn`, for example `max_tokens`. Applications streaming Claude through `client.beta.messages.toolRunner` in TypeScript should therefore read `stop_reason` after `finalMessage()` on every turn and stop before such tools run. Starting with 0.121.0, the runner also handles `pause_turn` without help, resuming the paused turn itself.